**Scope comparison: four ways to move Claude's adaptive thinking up or down**

Claude chooses its own amount of reasoning under adaptive thinking, but a developer can influence the choice. The available controls differ in role and reach.

| Control | When to use it |
| --- | --- |
| Effort level | First, as the main control over how often and how deeply Claude thinks |
| System prompt line | When the chosen level still gives too much or too little; it applies to every turn |
| Per-message effort | When the right depth changes partway through a cached conversation |
| Closing sentence in a user message | When one turn needs steering |

Order matters in the first two rows. Prompt wording is added after an effort level has been picked and found wanting.

A system prompt that should raise thinking throughout a conversation can contain:

```text
This task involves multistep reasoning. Think carefully before responding.
```

One that should lower it throughout can contain:

```text
Thinking adds latency and should only be used when it will meaningfully improve answer quality, typically for problems that require multistep reasoning. When in doubt, respond directly.
```

The narrowest control is a sentence at the end of a single user message: `Please think hard before responding.` for more, or `Answer directly without deliberating.` for less. Either one leaves the cached prompt as it is, which suits a long chat where one question is far harder than its neighbors.

Claude Sonnet 5.6 is an exception on the downward side. Requesting a direct answer from it can introduce mistakes in multistep calculations. To make Claude Sonnet 5.6 think less, open the conversation with the system prompt text given in that model's prompting guide.